# The Two QuickBooks Reports Behind the month-end-prep Skill

The month-end-prep skill is part of Anthropic's small-business plugin, published in the GitHub repository anthropics/knowledge-work-plugins. Its QuickBooks reconciliation reference directs Claude to gather two reports for the target month, meaning the month being prepared. One is the Profit and Loss (P&L) report. The other is the Transaction List by Date report, or an equivalent transaction register.

## The summary report

The P&L comes through the QuickBooks connector with three settings. The date range runs from the first day of the target month to the last, all accounts are included, and the accounting method is Accrual. That method changes only when the user has said that they run cash-basis.

Later steps of the skill rely on five P&L fields:

| Field | Meaning |
|---|---|
| `TotalRevenue` | Top-line revenue |
| `GrossProfit` | Revenue minus COGS (cost of goods sold) |
| `GrossProfitMargin` | Computed as GrossProfit / TotalRevenue |
| `NetIncome` | The bottom line |
| `TotalExpenses` | Subtotal of operating expenses |

`GrossProfitMargin` is the one entry that the skill tells Claude to calculate, by dividing gross profit by total revenue.

## The detail report

The Transaction List by Date report covers the same month at the level of individual lines. The skill uses this line-item detail for two jobs: flagging transactions that are uncategorized and detecting duplicates. The P&L therefore supplies the month's totals, while the register supplies the rows that those two checks examine.